A session's `/workspace` files can disappear shortly after an agent is unpaused on self-hosted Claude Managed Agents, even though they lasted through the pause itself. The cause is the session's idle time: a pause doesn't necessarily stop that clock, so a long pause can carry the session beyond its idle limit. Resetting the idle time just before the unpause request is the step to take.